**Q: If a Claude Desktop device moves to the Enterprise Admin Console, I can just push the same MDM profile again to pull it back, right?**

No. Once a device with a managed profile has moved, it keeps opening the console's configuration at later launches until its user signs out or switches away. Deploying the profile again doesn't move it back.

The exception is the procedure for returning a fleet to MDM. For MDM or bootstrap delivery, deploy your earlier profile with `deploymentMode` set to `3p` and `disableDeploymentModeChooser` set to `true`. Devices return to the profile's configuration at the app's next launch. Keep a key that restricts the deployment mode in the profile, because on Claude Desktop 2.37337.0 or later a device without one goes back to the console's configuration at its next launch.